**One response `id`, one continuation**

In the Claude API's Messages API, a message thread (beta, header `message-threads-2026-08-12`) links turns through response ids. The first request carries the whole conversation and `"thread": {"type": "create"}`. Later requests carry only new messages and name the response that they follow:

```json
"thread": {"type": "continue", "previous_message_id": "<previous id>"}
```

Each response `id` can be continued a single time. Two of the five thread error codes concern this rule.

`thread_continue_in_flight` arrives while another continue request from the same `id` is still running. That other request is usually the client's own earlier attempt. The client can wait for it to finish and continue from the `id` that it returns, or it can replay.

`thread_already_continued` arrives when the `id` has already been continued. The next turn belongs on the thread's latest response `id`. A client that never received that response has no such `id` and has to replay.

To replay is to send the full conversation, new messages included, in a fresh create request with `system` and `tools`. The same move answers `thread_not_found`, which means the API can't continue the thread.

The full set of codes looks like this:

| `error_code` | Status | `error.type` |
| --- | --- | --- |
| `thread_not_found` | 404 | `not_found_error` |
| `thread_already_continued` | 400 | `invalid_request_error` |
| `thread_continue_in_flight` | 400 | `invalid_request_error` |
| `thread_fingerprint_mismatch` | 400 | `invalid_request_error` |
| `thread_unsupported_request` | 400 | `invalid_request_error` |

All five come back before the model runs. The rejected request uses no tokens, and both the thread and its expiry time stay as they were.